**Sending a fixed number of paced calls to an MCP tool**

Some load tests need a set number of calls instead of a set time, delivered at a limited pace: exactly 500 calls, for example, with at most 50 starting each second. The MCP Inspector CLI handles this in one command, shown here for a `search` tool:

```bash
mcp-inspector --cli <server> --method tools/call --tool-name search \
  --tool-arg query=mcp --load --load-requests 500 --load-rate 50
```

The total comes from `--load-requests`, the per-second ceiling comes from `--load-rate`, and both require `--load`.